An engineer who automates exports for a finance team writes "I need balances" and wants a short answer that a script can act on.

In the TRES Finance plugin for Claude Code, the tres-report-advisor skill tells Claude how to respond. First comes the goal: "I need balances" could mean a current snapshot, a past point in time or a trend comparison. Claude is to infer it from context and ask one clarifying question only if the intent is genuinely ambiguous. It then recommends one primary report, naming the Excel tabs and columns to focus on, and mentions alternatives only when they add real value. The answer includes the API type, such as `EXTENDED_RAW_TRANSACTIONS`, so the report can be generated programmatically, plus any filters or date parameters that matter. It runs 3-6 sentences. The full catalog of the 18 TRES reports is in `references/report-catalog.md`.